**We use Claude Platform on AWS. Can I fetch a user profile with the usual api.anthropic.com URL and a bearer key?**

The call on Claude Platform on AWS looks different: it goes to a regional AWS host and is signed with your AWS credentials through curl's `--aws-sigv4` and `--user` options. For Get User Profile, an endpoint in the beta part of the Claude API reference, use:

```bash
curl https://aws-external-anthropic.$AWS_REGION.api.aws/v1/user_profiles/$USER_PROFILE_ID \
    -H 'anthropic-version: 2026-10-21' \
    --aws-sigv4 "aws:amz:$AWS_REGION:aws-external-anthropic" \
    --user "$AWS_ACCESS_KEY_ID:$AWS_SECRET_ACCESS_KEY" \
    -H "x-amz-security-token: $AWS_SESSION_TOKEN" \
    -H "anthropic-workspace-id: $ANTHROPIC_AWS_WORKSPACE_ID"
```

`AWS_REGION` appears in both the hostname and the signing string. Three headers go along: the API version `2026-10-21`, your session token in `x-amz-security-token`, and your workspace ID in `anthropic-workspace-id`.